**Per-user and managed configuration for Claude Desktop on 3P on Linux**

To configure Claude Desktop on third-party (3P) for one Linux user, use the app's in-app configuration window, which saves into `~/.config/Claude-3p/configLibrary/`. That directory is the local location, and no managed equivalent exists per user on Linux. An administrator who wants managed settings on a Linux device has exactly one place to put them, a JSON file at `/etc/claude-desktop/managed-settings.json`.